**IAM permissions for invoking Bedrock models from the Claude apps gateway**

*Writing the IAM policy for our Claude apps gateway. I granted `bedrock:InvokeModel` on the inference profiles. Is that enough for a Bedrock upstream?*

Not yet. The gateway's principal, meaning the AWS identity it runs as, needs two actions: `bedrock:InvokeModel` and `bedrock:InvokeModelWithResponseStream`. Grant both on the inference-profile ARNs and also on the underlying foundation-model ARNs. For the built-in model catalog in US regions, the resources are:

```
arn:aws:bedrock:<region>:<account>:inference-profile/us.anthropic.*
arn:aws:bedrock:*::foundation-model/anthropic.*
```

Replace `<region>` and `<account>` with your own values. While you're in the policy, add `bedrock:CountTokens` on the foundation-model ARNs too, so the gateway can count input tokens on the Amazon Bedrock upstream.